Results season leaves a sell-side analyst covering regional retailers short on time. He writes a note after each company reports, tracks upcoming stock-moving events in a spreadsheet he forgets to update, and has a first full report on a new name overdue.

Among Anthropic's financial services plugins for Claude, the equity research add-on matches this job. It writes earnings updates and initiating coverage reports, the reports that begin coverage of a stock. It also tracks catalysts, the events he keeps in that spreadsheet, and screens for new ideas. The plugin comes from the Financial Services marketplace and builds on the financial analysis core plugin, so he adds the core first on the Plugins page and equity research second. Anything it produces is AI-generated financial analysis, which a qualified professional should always review before it is used in decision-making.